`has_more` is the only reliable stop signal when paging through List projects or List project attachments in Anthropic's Compliance API, which serves these endpoints to Claude Enterprise organizations. While it is `true`, more results remain, even if the current page holds fewer entries than `limit` or none at all. Send the response's `next_page` token back as the `page` query parameter and continue. Paging is finished when `has_more` is `false`, as in this final attachments page (entries omitted):

```json
{
  "has_more": false,
  "next_page": null
}
```